# Self-test: CMEK, retention, and preservation

Customer-managed encryption keys (CMEK) encrypt stored data under a key that the customer controls. Zero data retention (ZDR) comes in several forms; under Legacy ZDR on Claude Platform, Anthropic doesn't store prompts or responses. Mark each statement true or false before reading the answer.

**1. An organization on Claude Enterprise must give up Claude Code ZDR to use CMEK.**
False. Claude Enterprise allows the two together. The restriction is on Claude Platform, where CMEK and Legacy ZDR can't share a workspace.

**2. Using CMEK forces a Legacy ZDR organization on Claude Platform to retain data in every workspace.**
False. The organization switches one workspace to Standard data retention (30 days) and attaches the key there. Its other workspaces keep Legacy ZDR. In the switched workspace, retention can't be turned off once the key is attached.

**3. In such an organization, attaching a key to the default workspace can affect people who never picked a workspace.**
True. Retention can't be turned off in the default workspace after the key is attached, even for requests from people who didn't choose a workspace.

**4. Anthropic may preserve records outside the customer's key when there is exigent risk of serious harm.**
True. Examples are CBRNE weapons development, offensive cyberattacks, and imminent threats of violence. The other two cases are records that the law requires Anthropic to retain and violations of Section D.4 of Anthropic's Commercial Terms of Service, or of equivalent terms in the customer's other applicable agreement with Anthropic.

**5. Preservation outside the key never depends on a person's decision.**
False. Apart from screening for child sexual abuse material (CSAM), preservation requires a human reviewer's explicit decision and follows Anthropic's retention policy for commercial data.